During an outage of your key management service (KMS), Claude requests that store data under your key may go through for as long as 1 hour and then start failing. Chat messages and voice mode messages on Claude Enterprise are among such requests. The failures last until the connection to the key returns. This pattern occurs whenever Anthropic can't reach a customer-managed encryption key (CMEK), with a KMS outage being one possible cause.